**Owner questions about Claude's "Ask Your Org" project**

These answers concern enterprise search, the organization knowledge search project on Claude Team and Enterprise plans.

*Which connectors do I have to choose?* Connectors are the integrations with your work apps. After you click "Ask Your Org" in the left menu and then "Set up for your org", Claude prompts you to connect tools. Documents and Chat each require a connector. Email can be skipped, although it is recommended. The project offers only connectors that are enabled.

*Can I bring in tools beyond those categories?* Yes. The "+ Add more" button gives two routes: "Select another MCP" opens the Connectors directory, and "+ Add custom connector" adds a custom one.

*What decides the label that appears in the left panel?* The last setup screen lets you edit the project name, which is displayed as "Ask [Name field]". On that screen you also enter a description before clicking "Finish set up."

*Can I decline the project without setting it up?* You can click "Disable" instead of "Set up for your org", which turns the project off for the team.

*How do we retire it after setup?* An Owner has to disable the feature manually for the whole organization by locating "Ask Your Org" and clicking "Disable". That step removes the project from users' accounts.

*What if one member just wants it out of sight?* The project is starred in each user's sidebar by default while the feature is enabled. A user can unstar or hide it by clicking the "..." beside the project and selecting "Unstar".